An `anthropic_beta_claude_tag_bundle_target` resource keeps a Claude Tag Bundle attached until Terraform destroys it, and the destroy detaches the Bundle. That behavior matters when Terraform stops managing a Slack channel that stays in Claude Tag. To preserve the attachments, every bundle target resource the channel has is replaced with its own `removed` block that sets `destroy = false` under `lifecycle`, the same treatment the channel resource receives. Running `terraform apply` then finishes the job. The resource belongs to Anthropic's Terraform provider, which calls the Claude Tag API (beta, Claude Enterprise organizations only).